**Worked example: two Claude Code managed sources under `"merge"`**

An administrator delivers two admin sources to a machine running Claude Code v2.1.257. The higher-ranked one sets `managedSourcesBehavior` to `"merge"`, which combines the keys of every admin source and needs v2.1.242 or later.

| Key | Higher source | Lower source | Result |
| :- | :- | :- | :- |
| `sandbox.network.allowedDomains` | two domains | one other domain | all three domains |
| `allowManagedPermissionRulesOnly` | looser value | strict value | strict value |
| `allowedMcpServers` | list A | list B | list A only |
| `sandbox.ripgrep` | unset | set | the lower source's whole value |
| `cleanupPeriodDays` | `20` | `90` | `20` |
| `managedMcpServers` | `docs` | `docs`, `tickets` | `tickets`, plus the higher source's `docs` entry |
| `env` | variable X | variable Y | X and Y |

List keys, `permissions.allow` among them, gather entries from every source. Locks take the strictest value set anywhere, and a looser value applies only from the highest source when no source is strict.

`allowedMcpServers` is a restriction allowlist, so it comes whole from the highest source that sets it. The other keys in that group are `availableModels`, `allowedProviders`, `strictKnownMarketplaces`, `allowedChannelPlugins` and the `fallbackModel` chain. For `allowedProviders`, the machine's own list still limits the outcome.

`sandbox.ripgrep` and `sandbox.credentials.awsPairs` are taken whole, with no mixing of fields or entries, on v2.1.257 or later. Other strings, numbers and Booleans, such as `model`, follow the highest source that sets them.

Server names in `managedMcpServers` combine, and a name clash goes to the higher source's entire entry. `env` merges per variable, as it would under `"first-wins"` too.

To confirm which sources combined, the administrator runs `/status` and reads the `Setting sources` line.